"Preserved thinking" is the title of the Claude Platform documentation that explains a rule for applications built on Claude Fable 5.2 (`claude-fable-5-2`): editing earlier turns of a conversation invalidates thinking blocks. The rule deserves attention on this model because its adaptive thinking is always on and can't be disabled. Any code that modifies past turns before sending a conversation back should be checked against it.